**Q: Am I right that bash is meant as the flexible, catch-all option in the Claude Agent SDK, for jobs like digging through an email attachment?**

Yes. Anthropic's September 29, 2025 article "Building agents with the Claude Agent SDK" describes bash as a useful general-purpose tool that lets an agent do flexible work using a computer. The attachment case is the one Anthropic uses for its example email agent: the user might have important information stored in attachments, so Claude could write code to download the PDF, convert it to text, and search across that text to find useful information.